# Glossary: Claude Tag domain entries

The terms below belong to the Claude Tag API, which is in beta and available only to Claude Enterprise organizations.

**Domain entry.** A rule in a Bundle made of `match`, which selects requests, and `action`, which allows or blocks them. Error messages call it a Bundle Domain.

**`read_only`.** A boolean on each entry, spelled `readOnly` in the Java and PHP SDKs and `ReadOnly` in C# and Go. It is `true` when the entry has any setting that the API can't set, for example a condition, its own priority, or an approval requirement. The field has no connection to Claude Tag read-only mode.

**Read-only label.** A label in claude.ai that describes which methods an entry allows. Despite the name, it says nothing about the `read_only` field.

**`match.condition`.** An extra condition on the request, written in Common Expression Language (CEL). Responses show it, but the API can't write it, and its presence makes the entry read-only. When an entry fetched from the API goes back as an update, the body holds just `match` and `action`, with `match.condition` removed.

**Order of precedence.** The sequence in which Agent Proxy, in an environment that Anthropic hosts, checks attached Bundles, from the Slack channel outward.

**Own priority.** A setting on some read-only entries that shifts where they fall in the order of precedence. The API offers no way to assign it.

**`domain_limit_exceeded`.** The error code sent with `400` when a request tries to add an entry to a Bundle that has reached 500. The total covers entries that people added as well as those created through the API.